**Q: We've got a support line running through a call queue, and my teammate swears the Zoom Phone call handling API works on queues too, not only on individual people. Is she right?**

She is right, going by the call handling reference in the phone skill of the Zoom Plugin, a partner-built Claude plugin in the anthropics/knowledge-work-plugins repository. That file, `call-handling-patterns.md`, names three supported extension targets, meaning the kinds of extension whose call handling settings the API can address: users, auto receptionists and call queues. Your call queue is therefore on the list alongside individual users. The endpoints identify the target by `{extensionId}`, as in `GET /phone/extension/{extensionId}/call_handling/settings`.